**The data retention exemption for Covered Models**

Covered Models are the Claude models that require data retention. On Claude Platform, an organization that already has Legacy zero data retention (Legacy ZDR) can obtain a data retention exemption through the application for Enterprise Frontier Safeguards (EFS), a beta program that only companies approved by Anthropic can turn on. With the exemption, that organization can use supported Covered Models under Legacy ZDR.

Three limits define its reach. First, the exemption builds on an existing arrangement and doesn't switch Legacy ZDR on. Second, an organization qualifies only if it is for internal use and has HIPAA readiness turned off. Third, an exemption that comes from the EFS application leaves out Cyber Verification Program requests.

Products used by people outside your company fall outside the exemption, because they count as **Customer use**. This holds whether or not the product is a promptable offering, meaning a product whose outside users prompt the model and get open-ended responses. The **Customer use** setting is applied during the Finish setup step, and you can't reverse it yourself once the product's organization has it.

A company that wants supported Covered Models under Legacy ZDR in such a product picks one of two routes before that step. It can accept separate terms, which the Verification Portal, Anthropic's site for applying to programs, offers after approval once an organization is set to **Customer use**. If the product is a promptable offering, the company gives this access only to eligible customers. A company with no promptable offering has a second choice: asking its account team or Anthropic support for the same access without accepting those terms.